"We already reviewed it," says one of two developers behind a home-repair advice app on the Claude API. They checked their test suite carefully when they wrote it. Tomorrow they run all cases for the first time at real cost, and next week they begin iterating on the prompt to raise the score.

Both events call for another pass of the eval health checklist, the audit of an eval's cases, scaffolding, metrics, scoring and signal. Run it once more before the first full paid pass. Run it again before round 1 of a hillclimb, the process of repeated changes measured against the eval.

These two checkpoints hold whether the team built the eval itself or received it from someone else. A broken eval gives confident numbers in the wrong direction, and a hillclimb multiplies that error.